**What Enterprise Frontier Safeguards combines**

Enterprise Frontier Safeguards (EFS) from Anthropic has two parts. One is automated safety monitoring. The other is an option to keep the retained monitoring data in cloud infrastructure that the customer controls. Anthropic is introducing EFS for organizations that find Anthropic-held retention difficult because of privacy or regulatory obligations, in the context of Covered Models (Claude models designated for additional safeguards) such as Claude Fable 5.2, Fable 5.1, and Fable 5. The rollout is phased and begins in Fall 2026.